`limited` networking with no other fields set allows no hosts at all in a Claude Managed Agents (beta) cloud environment. Files, memory stores and GitHub repositories attached to the session stay available under this setting. When the sandbox makes a request on port 80 or 443 and it is refused because the host is not allowed, the response is a 403 that names the blocked host.